Handing work to an existing session and waiting for it to finish follows three steps: open the stream, send the task text, and iterate events until the session goes idle. In Python, with the instruction stored in `task`:

```python
with client.beta.sessions.events.stream(session.id) as stream:
    client.beta.sessions.events.send(session.id, events=[
        {"type": "user.message", "content": [{"type": "text", "text": task}]}
    ])
    for event in stream:
        if event.type == "session.status_idle":
            break
```

The task travels as a `user.message` event containing a text block. These `stream` and `send` methods are part of the Claude Managed Agents beta.